**Listing Safety Cases: what 401, 403, and 404 call for**

Listing Safety Cases through the Safety Cases API can fail with a 401, 403, or 404 error. All three statuses share one response: check your setup against the "Get access" instructions for the API. Go through each step, whichever of the three codes came back from the list request.